**Running `add-imap-uid.sql` with `sqlite3`**

The `sqlite3` command, the SQLite CLI, is the manual way to apply the IMAP UID migration in the email-agent demo of the anthropics/claude-agent-sdk-demos repository. It opens the demo's database file, `database/emails.db`, and reads the migration's SQL through shell input redirection. The migration adds the `imap_uid` column, which stores IMAP server UIDs, to the `emails` table.

```bash
sqlite3 database/emails.db < database/migrations/add-imap-uid.sql
```